Is an eval runner writing its traces in the format that the claude-api skill's full viewer expects? Rendering a whole report and clicking through the Transcripts tab is one way to find out. The full report builder also offers a mode that lints the traces and renders nothing, which answers the format question directly. That mode is selected by appending a flag to the builder's command:

```
build-report.mjs <flow> --check
```